Is an existing toolchain recent enough to call the Claude API through Anthropic's library? Compare it with these floors: TypeScript needs 5.0, Bun needs 1.0, Deno needs v1.28.0, Nitro needs v2.6, and Node.js needs 20 LTS or a later release that is not end-of-life. Deployments on Vercel Edge Runtime or Cloudflare Workers also qualify. Plain JavaScript projects can use the library too. It is the Anthropic TypeScript SDK, published on npm as `@anthropic-ai/sdk`:

```bash
npm install @anthropic-ai/sdk
```